A script launched by Claude in a Claude Agent SDK session can write to `/secrets` even when a deny rule of `Edit(//secrets/**)` is in place. The rule makes Claude Code block Claude's own file tools, and a script that opens files itself isn't using those tools. Keeping sandboxed commands out of that location is handled elsewhere: turn on Bash sandboxing, then add the path to the setting named `denyWrite`.